A good Claude Cowork prompt does three things. It names the deliverable, meaning the thing Claude should produce. It names the inputs, meaning the material Claude should work from. It also names any additional specifics or nuances that Claude would need to get the job done. A user delegating a task to Cowork can check a draft prompt against these three items before sending it.